**The "bound to a different conversation" error: where the change is**

"The block is bound to a different conversation" is a Claude API 400 error on models with preserved thinking, such as `claude-opus-5-6`. It means a thinking block failed the prefix check, which verifies that the content before the block is unchanged. The edit your code made sits before the first block the API names. Where the API can tell, an extra sentence identifies it: `system`, `tools`, the first differing message or block, missing or new content, or an earlier thinking block that is missing or out of order. That sentence can be reworded, so code shouldn't match on it.